**No thinking block in the response even though thinking is on**

*I set `thinking={"type": "adaptive", "display": "summarized"}` on Claude Sonnet 5.5 with effort `"low"`, and only text came back. I assumed every response would include reasoning. Is this a bug?*

It's expected behavior. With adaptive thinking, Claude Sonnet 5.5 decides for each request how much to reason, and at the lower effort levels it may conclude that a problem needs no thinking at all. The response then has no `thinking` block, so your code shouldn't assume one exists.

The Claude Cookbook's extended thinking example shows this with a puzzle about scheduling five talks, run at four effort levels:

| Effort | Thinking summary length |
|---|---|
| `"low"` | 0 characters |
| `"medium"` | 0 characters |
| `"high"` | 423 characters |
| `"xhigh"` | 813 characters |

Raise the value in `output_config={"effort": ...}` to make Claude think harder.